# Questions about connector policy and Microsoft 365 in Claude Desktop v18.57950.1

These answers cover third-party (3P) deployments of Claude Desktop and the release of 2026-12-08.

**Why export the firewall allowlist again?**
The list in the Setup window grew. For the built-in Microsoft 365 connector, it came to include `*.svc.ms` and the SharePoint domains of your cloud, which is where file content comes from. A fresh export shows the new rows, which belong in your firewall or proxy.

**Why did Chat send mail without asking?**
Check `toolPolicy`, the setting that gives connector tools values such as `allow` and `ask`. This release started to count an `allow` that names a Microsoft 365 tool for sending mail, changing events or posting in Teams, provided that device management or the Admin Console set it. Chat and Cowork on people's computers then skip the question.

**Does an `allow` written before the update count?**
Yes, an entry set earlier has the same effect. Changing it to `ask` keeps approval.

**How do wildcards and exact names combine for other managed servers?**
For `toolPolicy` in `managedMcpServers`, suppose that `"*"` is `ask` and one tool is `allow` under its exact name. Before this release, that tool asked at every call. After it, the tool no longer did so in Chat and Cowork.

**Is that also true in Code?**
No. Claude Code's usual approval still applies in Code.